Collect, mark, clear, stop, store: that is the order in which Anthropic's Python tutorial program for async tools on the Claude Messages API shuts down. It collects finished results with `unsent = take_finished(0)`, appends one failed `tool_result` per ID in `running`, calls `running.clear()` and `packages.clear()`, stops the work with `stop.set()` and `executor.shutdown(wait=False, cancel_futures=True)`, and stores everything with `add_results(unsent)` when `unsent` isn't empty. These steps make up `end_running_calls()`, which is attached to the loop like this:

```python
try:
    run_loop()
finally:
    end_running_calls()
```